# Design Note: Keeping Gateway Tool Entries Accurate

**Scope.** Our agent runs on Claude Managed Agents for Amazon Bedrock (beta) and gets MCP tools from an Amazon Bedrock AgentCore Gateway. We control individual tools through entries in the MCP toolset's `configs` field. Tools with no applicable entry use the toolset's `default_config`.

**Names come from the gateway.** Each thing placed behind a gateway, whether an AWS Lambda function or our own MCP server, is a target. The gateway exposes a target's tools as `<target>___<tool>`, with three underscores as the separator. Our `tickets` target has a `search_tickets` tool, so its entry must be named `tickets___search_tickets`.

**Decision 1: validate against the gateway's tool list.** Reading the agent back cannot confirm a name. An entry whose name isn't exact is still displayed, yet it doesn't apply, and the tool follows `default_config`. The API returns no error for the mismatch. We therefore compare every entry name with the gateway's tool list before sending it.

**Decision 2: repeat the comparison after gateway changes.** Whenever the gateway's targets or tools change, we run the check again. A mismatch that slips through can leave a supposedly disabled tool enabled. Under the `auto` or `always_allow` permission policy, it can also let a call run that we meant to hold for approval.

**Decision 3: treat removal as a settings change.** When we send a toolset without one of its entries, that entry is dropped. Its tool then takes the toolset's settings, enabled state included. Before deleting an entry, we confirm that those settings are what we want for the tool.